**`autoModeEnabled` (Claude Desktop on 3P)**

The `autoModeEnabled` key controls Auto mode, in which a safety classifier reviews Claude's actions and blocks risky ones. Auto mode needs a model that supports it. The key has three states:

- **Not set**: Code sessions offer Auto mode, and new sessions start in it unless the user has already chosen another mode or a Claude Code `permissions.defaultMode` applies.
- **`true`**: the mode is also offered in tasks in the Claude tab.
- **`false`**: Auto mode is removed from both tabs.